**HubSpot `tasks` object**

The `tasks` object is a HubSpot engagement type served by the generic v3 endpoint `/crm/v3/objects/tasks`. In the HubSpot CRM API reference of the `hubspot` plugin (anthropics/claude-tag-plugins), its key properties are `hs_task_subject`, `hs_task_body`, `hs_task_status`, `hs_task_priority`, `hs_task_type` and `hs_timestamp`. Values of `hs_task_status` include `NOT_STARTED` and `COMPLETED`, and those two are not the complete list. A create request must include `hs_timestamp`.

```
GET /crm/v3/objects/tasks?properties=hs_task_subject,hs_task_body,hs_task_status,hs_task_priority,hs_task_type,hs_timestamp
```